# How a Claude Enterprise tenant's structure shapes Compliance API setup

A Claude Enterprise tenant has exactly one parent organization. The parent centralizes identity, SSO and SCIM for the workload organizations beneath it, which are called its linked organizations. It holds no workloads of its own, no Claude API keys and no Admin API keys, and it does not appear in Claude Console at `platform.claude.com`. For that reason, Compliance Access Keys, the Compliance API keys that Enterprise owners create, come from **Organization settings** in claude.ai and not from the Console.

Enablement follows this hierarchy. The Compliance API is switched on at the parent level, and the setting cascades to every linked organization, whether it is a claude.ai organization or a Claude Console one. Normally the primary owner does this on the API settings page in claude.ai. When the parent is enrolled in Centralized Management, a parent organization owner does it on the API keys page at `admin.claude.com/api-keys` instead.

Enabling is the first step of setup, and it has effects before any key exists. It starts activity recording. For Claude Enterprise organizations it also starts transcript capture for local sessions, meaning sessions on users' machines.

Key coverage does not cascade in the same way. A Compliance Access Key's access is set at the moment of creation, and a new key covers a single organization unless you create it at admin.claude.com. A tenant can therefore have the API enabled in all linked organizations while a key made in claude.ai reaches only one of them. These keys are offered only to organizations that belong to a Claude Enterprise tenant.